**The customer hit approve on Claude's page. What arrives at my redirect URI, and what's left for my back end to do?**

In Linked billing (Claude Platform OAuth beta), `auth.claude.com` redirects the browser back with a code, and the browser delivers that code to your back end.

Check two callback parameters first. The `state` must match the value you stored, and `iss` must be `https://identity.anthropic.com/users`. Stop if either is missing or wrong. An `error` parameter in place of a code means that no connection was made.

Next, send the code to `auth.claude.com` in the code exchange, and do it at once, because the code expires after 5 minutes. You get back the connection ID and OAuth tokens. Store them, since the exchange returns the tokens only once.